A developer at a bike-share operator is retyping tool names and parameter lists from an internal fleet server into an agent's configuration, and typos keep creeping in.

The server uses the Model Context Protocol (MCP), so it can list its own tools. In Claude Managed Agents (beta), each listed tool is declared on the agent as a `custom` tool, one that your code runs. MCP's `name`, `description` and `inputSchema` correspond one to one with the custom tool's fields. In Python:

```python
from typing import Any, cast
from anthropic.types.beta import BetaManagedAgentsCustomToolParams
from mcp import types

def to_custom_tool(tool: types.Tool) -> BetaManagedAgentsCustomToolParams:
    return {
        "type": "custom",
        "name": tool.name,
        "description": tool.description or tool.name,
        "input_schema": cast(Any, tool.inputSchema),
    }
```

A description is required and must be non-empty, so the tool's name fills in when the server gives none. The cast passes the schema dictionary unchanged to the SDK's typed parameter.